Listing a GitHub organization's repositories one by one isn't required for write access in a Claude Tag Bundle. A single entry can stand for all that the GitHub App reaches in the organization now, plus any it reaches later. That entry is `owner/*`, or `host/owner/*` on a GitHub Enterprise host, and the read-only list doesn't accept it. These rules apply in the beta Claude Tag API, which only Claude Enterprise organizations can use.